**Is a blank reasoning string a bug?**

No. A log line that shows nothing for `block.thinking` (the reasoning field of a thinking block in a Claude API response) is the expected output on Opus 4.7+, Sonnet 5+, Fable 5/5.1/5.2 and Mythos 5/5.1/5.2 when the request did not ask for the text. These models leave it out by default. With the TypeScript SDK, the fix is one extra key in the `thinking` object, `display: "summarized"`, where `client` is an `Anthropic` instance:

```typescript
const response = await client.messages.create({
  model: "claude-opus-5-6",
  max_tokens: 16000,
  thinking: { type: "adaptive", display: "summarized" },
  messages: [{ role: "user", content: "What is 27 * 453?" }],
});
```